# Comparing the Identifiers Under `sources.model` and `sources.reply_mode`

In the Anthropic Terraform provider, the `anthropic_beta_claude_tag_slack_channel` data source describes a Slack channel set up for Claude Tag. Its `sources` attribute says which settings level each value in `settings` comes from. Four levels under `sources.model` and `sources.reply_mode` carry identifiers, all read-only strings, and they differ in name, meaning and prefix.

| Level | Attribute | What it identifies | Starts with |
|---|---|---|---|
| `slack_channel` | `slack_channel_id` | The channel | `slch_` |
| `slack_parent_channel` | `slack_channel_id` | The parent channel | `slch_` |
| `slack_workspace` | `slack_workspace_id` | The workspace | `slws_` |
| `slack_grid_channel` | `slack.channel_id` | The channel, by Slack's identifier | `C` or `G` |
| `slack_grid_channel` | `slack.workspace_id` | The workspace the channel is in, by Slack's identifier | `T` |

The first two rows share both an attribute name and a prefix. Only the enclosing level tells them apart: `sources.model.slack_channel.slack_channel_id` refers to the channel, while `sources.model.slack_parent_channel.slack_channel_id` refers to its parent. The same holds for the matching paths under `sources.reply_mode`.

The grid level stands apart from the other three. It nests a `slack` attribute that holds Slack's own identifiers for the channel under another workspace, such as `C0456EFGH` for `channel_id` and `T0123ABCD` for `workspace_id`. A workspace can therefore appear in two forms: as an `slws_` identifier at the `slack_workspace` level, or as a `T` identifier inside `slack_grid_channel.slack`.

The data source's `find_one_by` lookup reuses two of these names with another meaning. Its `slack_workspace_id` and `slack_channel_id` take Slack's identifiers, not the `id` of the workspace or channel object.